**A connected stack alone doesn't open the route**

Having cloudflared and the proxy connected from your network meets only one requirement for reaching private Model Context Protocol (MCP) servers through Claude Platform. An active CA certificate is the other. With both in place, the MCP tunnel (research preview) is considered active, and the servers become reachable in two places: the Messages API and Claude Managed Agents. Don't expect the same tunnel in claude.ai, since Console-created tunnels aren't available there as connectors.